**Got a prompt I can paste to merge a folder of threads and notes into one design spec?**

Here is the example prompt for Claude Cowork. First point Claude at a working folder that contains your exported Slack threads, meeting notes and screenshots, then send:

```
Assemble everything in this folder into a single design spec. Structure it as problem, goals, constraints, proposed solution, open questions, and out of scope. Quote the source for any decision already made and flag anything contradictory.
```

It sets six sections in a fixed order, asks for a quote behind each decision already made, and asks Claude to flag contradictions. The Design plugin isn't required for it to work. Claude writes the assembled spec back to the same folder.